Dreaming in Claude Managed Agents, which reviews past sessions and produces a reorganized version of an agent's memory, leaves developers a choice about oversight. One option is to let dreaming update the memory on its own. The other is to review the changes before they are applied. Anthropic described both options when it announced the research preview on May 6, 2026.